**Q: I can't find "Automatically approve" in Cowork, and I don't see a way to bypass permissions there either. We're on Claude for Government.**

**Automatically approve** is the name Cowork shows for Auto mode, and members of Claude for Government cannot switch to it by default. An administrator has to set the **Auto mode** setting to **Allowed** on the Config page. After that, Claude Desktop offers it in Cowork and in Code sessions, and members can also switch the Claude Code command-line tool to it.

The second option isn't hidden behind a setting. Cowork does not offer a bypass-permissions mode at all. The **Bypass-permissions mode** setting concerns Code sessions and the command-line tool.